After a colleague tightened the site's response headers, a developer at a real estate agency found that virtual home tours had stopped starting. The console showed "Failed to load WebAssembly module".

The tours run on the Zoom Meeting SDK Web, and the troubleshooting guide in the partner-built Zoom plugin explains this error: the WebAssembly (WASM) files are being blocked by the page's Content-Security-Policy, or CSP. The remedy is a change to the policy's `script-src` directive. Either `wasm-unsafe-eval` or `unsafe-eval` must be added there.

```
script-src 'self' 'wasm-unsafe-eval' ...
```

The developer asks the colleague to add one of those two values to `script-src` in the agency's policy so the WASM files are no longer blocked.